An investor newsletter tool feeds Claude the text copied out of quarterly reports. When users ask about the revenue bar chart, no useful answer comes back, because copying the words left the chart behind.

Sending the PDF itself solves this. With PDF support in the Claude Messages API, available on all active models such as `claude-opus-5-6`, the model receives an image of every page together with its extracted text. Questions can then target charts, diagrams and other non-textual content, and the response can draw on both the words and the visuals. The report goes in a `document` block, here as Python message content with `pdf_data` holding the base64-encoded file:

```python
[
    {"type": "document", "source": {"type": "base64", "media_type": "application/pdf", "data": pdf_data}},
    {"type": "text", "text": "What trend does the revenue chart show?"},
]
```

Since this relies on vision, the limitations of Claude's other vision tasks apply too.